**Your tool results go first, then the advisor runs**

In one turn, a Claude executor model might request a custom shell command and also ask the advisor model for guidance through the beta advisor tool, leaving that call pending. The application's job is to execute the command and return its `tool_result` block. The advisor call then runs at the beginning of the next request, after those results are sent. A response in this state ends with `stop_reason: "tool_use"`, whereas a dangling advisor call with no client tool waiting ends with `"pause_turn"`.